# Code Review: Removing a Telemetry Destination on Claude Platform on AWS

A teammate submitted this cleanup command for a telemetry destination, which is a target that the Claude API sends spans to:

```bash
curl https://aws-external-anthropic.$AWS_REGION.api.aws/v1/organizations/telemetry_destinations/$ANTHROPIC_AWS_WORKSPACE_ID \
    -X DELETE \
    -H 'anthropic-version: 2026-10-21' \
    -H "Authorization: Bearer $ANTHROPIC_API_KEY"
```

**The method and host are right.** `DELETE /v1/organizations/telemetry_destinations/{destination_id}` is the correct endpoint, and the regional `aws-external-anthropic` host is the one for Claude Platform on AWS.

**The path holds the wrong ID.** The only path parameter is `destination_id`, a string of the form `tdst_...`. The workspace ID belongs in the `anthropic-workspace-id` header.

**The authentication comes from another platform.** A Bearer API key is how the `api.anthropic.com` request authenticates. The Claude Platform on AWS request is signed with SigV4, the AWS signing scheme, using an access key pair, and it sends the session token in `x-amz-security-token`.

**The scope may be wider than intended.** Putting a workspace ID in the path suggests that the author had one workspace in mind. This endpoint deletes the whole destination along with its workspace list, and the destination can't be restored afterward.

Here is the corrected command:

```bash
curl https://aws-external-anthropic.$AWS_REGION.api.aws/v1/organizations/telemetry_destinations/$DESTINATION_ID \
    -X DELETE \
    -H 'anthropic-version: 2026-10-21' \
    --aws-sigv4 "aws:amz:$AWS_REGION:aws-external-anthropic" \
    --user "$AWS_ACCESS_KEY_ID:$AWS_SECRET_ACCESS_KEY" \
    -H "x-amz-security-token: $AWS_SESSION_TOKEN" \
    -H "anthropic-workspace-id: $ANTHROPIC_AWS_WORKSPACE_ID"
```